**Who enforces a limit on a long-running Claude task?**

When an agent on the Claude API runs too long, the limit can act on the model or be shown to it. If your own code or the API cuts the work off from outside, that limit is called a stop. If the model is given a count it can read so that it paces its work accordingly, that limit is called a signal. A turn cap belongs to the first kind and a last-call message to the second.